**Adding Claude Platform on AWS to a Ruby app, with explicit AWS access keys. Gems, class name, any gotchas?**

Install two gems, Anthropic's SDK and the AWS core library:

```bash
gem install anthropic aws-sdk-core
```

The class is `Anthropic::AWSClient`, the beta Ruby client for Claude Platform on AWS. The gotcha sits in the secret-key option. Ruby names it `aws_secret_access_key`, while Python calls the same thing `aws_secret_key`. Pair it with `aws_access_key`, and the client signs requests with SigV4 (AWS Signature Version 4).

Passing `api_key` as well would take precedence over that pair and send an `Authorization: Bearer` header. Set `aws_region` or export `AWS_REGION` too, because SigV4 signing needs a region and there is no default.